Some jurisdictions regulate automated decisions made without human review, so it matters who is affected, where those people are, and whether a human stays in the loop. AI-generated content raises a different issue: ownership of output and duties to disclose depend on jurisdiction and vendor terms, so the content type, the audience, and whether the vendor's terms of service address output ownership all need asking about. Both points are traps to flag for research in the `is-this-a-problem` skill of the product-legal plugin in anthropics/claude-for-legal.